**Q: Effort is just low, medium, high, isn't it?**

There are five levels for the `effort` field in an agent's `model` configuration object in the Claude API's Managed Agents beta (Create Agent, `POST /v1/agents`). The field controls how hard Claude works on each inference call.

At one end, `low` favors latency over reasoning depth. `medium` balances the two, and `high` favors reasoning depth. Beyond those three come `xhigh`, which is extra-high effort, and `max`, the maximum, which favors reasoning depth over latency.

One caveat applies to `xhigh`: not all models accept that level. Any level can be written as a bare string, such as `"max"`, or as an object, such as `{"type": "max"}`.